**`max_tokens` and `timeout` under `BetaAutoResumeMiddleware`**

`max_tokens` and `timeout` are per-request values when the Anthropic Python SDK's `BetaAutoResumeMiddleware` is active. That middleware finishes a turn that stopped early by sending further requests, so one call may span several of them, and each request gets the `max_tokens` and `timeout` on its own. Neither setting bounds the whole turn.

Failures surface to the caller: when a request that resumes the turn fails, the call raises that request's error.